# Modeling Compliance API chat data in your own store

An archive of claude.ai chats for a Claude Enterprise organization maps well onto two tables, because the Compliance API delivers the data through two endpoints.

## Chats table

List chats (`GET /v1/compliance/apps/chats`) supplies metadata and no message content. Each entry in `data` carries:

| Field | Example value |
|---|---|
| `id` | `claude_chat_01H5CWunD7RpVJ5bHa8RCkja` |
| `name` | `Product Requirements Discussion` |
| `created_at`, `updated_at` | `2026-04-10T08:09:10Z`, `2026-04-10T09:10:11Z` |
| `deleted_at`, `project_id` | `null` |
| `model` | `claude-opus-5-6` |
| `user` | object with `id` and `email_address` |
| `href`, `organization_uuid`, `tags` | link, UUID, `{"cost_code": "CC-4410"}` |

The top-level `first_id`, `last_id` and `has_more` fields drive pagination and do not describe a chat.

## Messages table

Get chat messages returns a chat's messages, attached files and inline artifacts, which are structured documents Claude generates within a chat:

```bash
curl --fail-with-body -sS \
  "https://api.anthropic.com/v1/compliance/apps/chats/claude_chat_01H5CWunD7RpVJ5bHa8RCkja/messages" \
  -H "x-api-key: $ANTHROPIC_COMPLIANCE_ACCESS_KEY" \
  -H "anthropic-version: 2026-10-21"
```

Allow for more than text in `content`. When a chat in the unified Claude experience continues in a session in the cloud, it remains one chat, so it needs one row in the chats table. Claude's work there shows up as `tool_use` blocks holding a tool's `name` and `input`, and as `tool_result` blocks holding output, joined through `tool_use_id`. A `tool_result` may also contain connector text kept in a file. Certain content is excluded from what chat messages return.

## Deletion marker

A user's deletion in claude.ai takes the message content, attached files, tool-generated files and artifacts with it, apart from some defined content that remains after a delete. When an entry arrives with `deleted_at` populated, nothing is left to fetch, so mark the row deleted instead of updated.